To obtain the software for running the Managed Agents service in your own cloud account or data center, first find out if a Claude Console organization that you belong to has access. If one does, sign in to the Claude Console and switch to it. Otherwise, contact your Anthropic account team, which takes requests for the self-hosted Claude Managed Agents download.